SEP-985, SEP-990, SEP-991, SEP-1046, SEP-2207 and SEP-2468 are the Final Standards Track Specification Enhancement Proposals (SEPs) on authorization in the Model Context Protocol (MCP). With creation dates:

- SEP-985 aligns OAuth 2.0 Protected Resource Metadata with RFC 9728 (2025-07-16).
- SEP-990 enables enterprise IdP policy controls during MCP OAuth flows (2025-06-04).
- SEP-991 enables URL-based client registration using OAuth Client ID Metadata Documents (2025-07-07).
- SEP-1046 supports the OAuth client credentials flow (2025-07-23).
- SEP-2207 gives OIDC-flavored refresh token guidance (2026-02-04).
- SEP-2468 recommends the issuer (`iss`) parameter in MCP auth responses (2026-03-25).